**Self-test: argument shapes in the Anthropic Python SDK**

Answer each item before reading the line below it. In all of them, `client` is an `Anthropic()` instance.

**1. Put `"text/plain"`, `"file.txt"` and `b"my bytes"` in the order that a file upload expects.**
Filename comes first, content second and content type last: `client.files.upload(file=("file.txt", b"my bytes", "text/plain"))`.

**2. Name the other two values that `file` accepts.**
One is a `BinaryIO` file-like object. The other is a `PathLike` object, as in `client.files.upload(file=Path("/path/to/file"))`. The async client takes the same arguments and reads a path's contents asynchronously without extra code.

**3. A Message Batch is an array of requests submitted together. Where does `max_tokens` go in a batch item?**
It goes inside `params`, which mirrors a standard Messages API request. The sibling key is the identifier `custom_id`.

```python
client.messages.batches.create(
    requests=[
        {
            "custom_id": "my-second-request",
            "params": {
                "model": "claude-opus-5-6",
                "max_tokens": 1024,
                "messages": [{"role": "user", "content": "Hi again, friend"}],
            },
        }
    ]
)
```

**4. Which two string values matter when reading batch output?**
The first is `'ended'`, the `.processing_status` at which `client.messages.batches.results(batch_id)` gives access to results. The second is `"succeeded"`, the `entry.result.type` to check in the loop before printing `entry.result.message.content`.

**5. `get_weather` is a Python function decorated with `@beta_tool`. What goes in `tools` so that calls to it run automatically?**
The function itself goes there, passed to the tool runner in the `beta` namespace, and the runner is then iterated.

```python
runner = client.beta.messages.tool_runner(
    max_tokens=1024,
    model="claude-opus-5-6",
    tools=[get_weather],
    messages=[{"role": "user", "content": "What is the weather in SF?"}],
)
for message in runner:
    print(message)
```